The message to the salon owner read: "Put together some test cases for the booking assistant. Good mix, looks reasonable. OK to go?" She runs a pet-grooming chain whose assistant is built on Claude, and the note gives her nothing to check.

These cases are the inputs of an eval, the scored test that will measure the assistant, and approving them requires seeing them. The reviewer should get the actual inputs, all of them, in place of a summary. Any remarks about the set should be quantitative: counts, named cases, measured scores.

A usable note links the full list and says something like: "45 cases: 20 new bookings, 15 reschedules, 10 price questions. None covers cats. `resched-04` and `resched-09` are near duplicates." When the developer needs her to label one particular case, the question should quote that case's relevant lines directly.